**Some of our prompts and tool outputs are long. Is there a cap on how much of that ends up in a single exported span, and can I see it with the Anthropic Terraform provider?**

There is, and the `anthropic_beta_telemetry_destinations` data source reports it as `items.traces.max_content_bytes`. This read-only Number is the most bytes of content that one exported span can contain. A value of `null` means that only the API's maximum applies.

Content here means model prompts and responses, and tool inputs and outputs. When content is longer than the limit, the API shortens it to this size before it delivers the span. The limit applies once the destination's `items.traces.content_mode` is `content`.